Live transcription in the Zoom Video SDK for Web delivers both interim and final text, and a boolean named `done` tells them apart: false marks interim text and true marks final text. Alongside it come `text`, `msgId`, `userId`, `displayName`, `language`, `timestamp` and a `source` field that distinguishes `'caption'` from `'translation'`. The event that carries this payload each time transcription text arrives is `caption-message`, documented in the Zoom plugin in anthropics/knowledge-work-plugins.

```javascript
client.on('caption-message', (payload) => {
  if (payload.done) {
    console.log(payload.displayName, payload.text, payload.source);
  }
});
```